A bug confined to the file-handling path of your AI security server can still take down every check in the organization, including prompt and tool call checks that were working fine. Failures aren't tallied separately by frame kind, and only the **Test connection** test prompt is left out of the count. The reason is that Inference hooks (Claude Enterprise only) feed failures from prompt, tool call and file frames into a single shared circuit breaker.